**A code-review agent working with no code**

Mei set up an agent on Claude Managed Agents (beta, Claude API) to review her team's private repository. The session ran normally, yet the agent could not see a single source file. She had expected a login problem to halt everything.

In the results of `GET /v1/sessions/{session_id}/events` she finds a `session.error` event with `error.type` set to `repository_authentication_error`. The repository host either rejected the credentials, or required credentials and received none.

The `retry_status` field, which tells the client what to do next, is always `retrying` for this error:

```json
"retry_status": {"type": "retrying"}
```

Here that value reflects the fact that the session keeps running without the repository. A running session therefore does not prove the clone worked, so Mei watches for this error type and checks the credentials she supplies when it appears.